**A note to a new engineer on what our sandboxes may hold**

You will be working on agents that each serve one customer inside a sandbox. We bill their Claude API calls through Linked billing, part of Claude Platform OAuth, which is a Beta Service whose behavior can change and which might not suit production use. Each linked customer has an OAuth access token that can bill only that customer, plus a refresh token that obtains new ones. Read section 4.1(b) of the Linked Billing Beta Terms before you build this setup, and take any question about it to our Anthropic account team.

A sandbox gets one secret: the access token of the customer it serves. The refresh token stays in our back end, which does the refreshing and sends each new access token in. No sandbox ever receives another customer's token.

When the back end works out which customer a sandbox belongs to, it uses the sandbox's own identity, such as its pod identity. A customer name or ID that the sandbox sends us is never the basis for that decision.

Sandboxes also run without a mounted identity token and without access to a cloud metadata server. Either one could give sandbox code a JWT that matches our app's client authentication or one of our federation rules, and with that JWT the code could authenticate as our app or as one of our service accounts.

You can confirm the token's limit yourself. Send a request with a customer's access token and name a different one of our user profiles. The API answers `400 invalid_request_error`.